**The unredeemable fallback credit token**

An unredeemable token in Claude's fallback credit beta (`fallback-credit-2026-07-01`) comes from two conditions together: server tools ran, and the request also set an output format or forced a tool. Both retry forms, the resend of the original body and the continuation of the partial response, are then rejected. Discard the token. Retrying without it is possible, but the server tools run again and are billed again, so the caller should be shown either that cost or the error.